User approval is the condition for an announcement draft to be created in Slack. First the user sees the composed announcement and is offered changes to its tone, its length or its formatting; only when they approve does Claude go on to make the Slack draft. This ordering is set by the Slack plugin's `draft-announcement` command, found in the anthropics/knowledge-work-plugins repository.